**Pull requests to the MCP Extension Support Matrix**

A pull request is how the MCP Extension Support Matrix gets updated. The matrix shows which Model Context Protocol (MCP) clients implement which official extensions, and the community maintains it. Once a developer has implemented an extension in a client, submitting a pull request that updates the matrix is the fourth and final step of adding extension support. Pull requests go to github.com/modelcontextprotocol/modelcontextprotocol/pulls, which is also the route for correcting inaccuracies.